Before anything is written to a law student's config in Anthropic's law-student plugin, the student is meant to see what the setting is now and hear how an edit affects other skills. The order is: display the existing value, request the replacement, describe the downstream effects, get confirmation, and save to the config last. This is the "Make the change" step of the `/law-student:customize` skill in the claude-for-legal GitHub repository.